**Two URLs for session events in Claude Managed Agents differ only by `/stream`. Same data, different format, or is there more to it?**

The connection behavior is different too.

```
GET /v1/sessions/{id}/events/stream
GET /v1/sessions/{id}/events
```

The first opens a real-time Server-Sent Events (SSE) connection. It is long-lived, and the server sends periodic heartbeats to keep it alive, so your client should expect it to stay open. The second is a plain paginated GET that returns a list of events immediately. It is not a long-poll, meaning it doesn't hold the request open until something new happens. Pick the stream to react as events occur, and pick the list when you want a quick answer and will ask again later.